**Which terms cover letting users sign in with Claude?**

Two things govern it. First comes whatever agreement the developer has with Anthropic, for instance the Commercial Terms of Service; second come the Service Specific Terms. The feature is supplied under them as prerelease software that may not suit production and whose parameters, endpoints and behavior may shift. Anthropic's name for this status of signing in with Claude is Beta Service.